Checking whether a built page matches its Figma mock, debugging a live site, and running automated tests all require Claude to see the deployed work in a browser. The workflow starts in the terminal, where Claude Code does the building. The output must be deployed to a URL Claude can reach. From there, Claude tests it in the browser and has direct access to errors in the console logs, network requests, and DOM state. The browser half of this build-test-verify loop is handled by Claude in Chrome, an extension for paid Claude plans.